For an amateur-astronomy observing planner, a Python developer wrote two small functions. One stamps a label on each outgoing Claude request, and the other prints the request. The printout never shows the label, although both functions clearly run.

Both are Anthropic SDK middleware: functions that receive the request, call `call_next(request)` to forward it, and return the response. Code ahead of that call is "before" code, and code following it is "after" code. Middleware nests in the order of registration, with each one wrapping the next. Whichever is registered first forms the outermost layer, so its "before" code runs earliest and its "after" code runs last.

The printer was registered first and saw the request before it was labeled. Swapping the two fixes it:

```python
client = Anthropic(middleware=[label_middleware, print_middleware])
```

On the way back the sequence reverses, and `label_middleware` handles the response last.